A systems administrator at a nonprofit sees a Claude Tag setting value for one Slack workspace and wants to know where it was decided: on the workspace, or somewhere the workspace inherits from. The response of Get Slack Workspace, a beta organization endpoint of the Claude API, answers this in `sources`, which names the settings level that each value comes from.

```
GET /v1/organizations/claude_tag/slack_workspaces/{id}
```

He gets `sources` in both ways of calling the endpoint. By default, `settings` holds what the workspace itself stores. With `include_inherited=true`, `settings` holds what applies once the organization's Slack defaults are taken into account. Either way, `sources` names the level behind each value, so he does not need to pass `include_inherited=true` just to receive it.